Priyanka manages a sales team and runs Claude Cowork in Auto mode, where an automated check reviews actions before they run. She also set her email-sending connector tool to "Always ask," a permission rolling out gradually on paid plans. Lately she has been clicking through those prompts without reading them, assuming the automated check still backs her up.

It doesn't for that tool. With a tool on "Always ask," Claude pauses until she either chooses "Allow once" or declines. Her decision takes the place of Auto mode's automated check for that tool, so she is the reviewer. Before selecting "Allow once," Priyanka should read what Claude is about to do, such as who the message goes to and what it says, and decline when it looks wrong.